**Jobs beyond Opus and Sonnet**

Some jobs stayed unfinished by Opus and Sonnet however high their effort level was set, yet one model completed them in Anthropic's testing, as reported on July 7, 2026 by Lydia Hallie of the Claude Code team. That model was Claude Fable, whose advantage is greatest on long tasks with many steps. Because no other model in the comparison costs as much per token, Hallie recommends reserving Fable in Claude Code for tasks that truly call for it.